A founder who wants to change how their Claude Managed Agent is designed is expected to do so later, either with the `/launch-your-agent` skill or in ordinary conversation. The close-out itself only reports and suggests, and earlier design choices are not reopened there. Repeating it has no effect beyond updating the page and the tables. This combination of idempotence and narrow scope is stated in the notes of the `wrap-up` skill in the GitHub repository anthropics/launch-your-agent.